**A stateless bridge and the instructions that come with it**

The `managed-agents/slack` directory of the anthropics/claude-quickstarts GitHub repository contains a bridge between Slack and Claude Managed Agents. When someone mentions the agent, Slack sends an `app_mention` event, and the bridge creates a Managed Agents session carrying routing metadata. Later, the `session.status_idled` webhook fires, and the bridge posts the answer into the Slack thread with `chat.postMessage`. The bridge is called stateless because the session's metadata (`slack_channel` and `slack_thread_ts`) is its only routing state, so it needs no database.

A project file named CLAUDE.md tells Claude what to do when a user asks to set up the bridge, get it working or debug it. It gives three steps in order.

First, Claude is to invoke the `/claude-api` skill, which loads the full Managed Agents API reference: agents, sessions, environments, events, webhooks, outcomes, multiagent, vaults and memory stores. This reference is the source of truth for any SDK call written or edited, and the file adds, "Don't guess field names." Exact shapes are in the skill's `shared/managed-agents-*.md` docs.

Second, Claude is to read the quickstart's `skill.md` and walk the user through it step by step. That file has the ordered checklist, a debugging table and the gotchas: scope vs event-subscription, `xoxb` vs `xapp`, workspace-scoped webhooks and retrieve-then-filter.

Extensions come third, after the base bridge works. Claude is told to ask which of them, if any, the user wants: a GitHub repo mount, MCP tools, outcomes, multiagent, a memory store or custom tools.